**Connectors, Enterprise Search, and Research in Claude**

Connectors, Enterprise Search, and Research are the Claude features for working with your tools, your company's knowledge, and the web. Two of the three have plan requirements. Research needs a paid plan, which means Pro, Max, Ultra, Team, or Enterprise. Enterprise Search is narrower and needs a Team or Enterprise plan. The Claude 101 course on Claude Academy teaches all three.